The head of a five-person development office has more projects than hands and no budget to hire. Looking for what a peer at a lean nonprofit thinks of AI tools, he finds a remark from Jay Martin, Marketing and Communications Manager at Montgomery County Food Bank in Texas. Martin said: "If you want your team of five to feel like a team of 15, use Claude. It allows more focused and precise work." The quotation appears in the food bank's Claude customer case study and expresses Martin's opinion rather than a measured staffing figure. He spoke from regular use: he was an early adopter, used Claude in Chrome daily for form building and website editing, and showed each team how to build a Claude project.